Mei teaches an evening course on AI platforms. While preparing a slide about Anthropic's hosted agent service, she wonders which data-handling arrangements it qualifies for and why.

According to cma-primitives.md in the anthropics/launch-your-agent repository, refreshed against the live docs on 2026-09-21, Claude Managed Agents is not eligible for Zero Data Retention (ZDR) or for a HIPAA BAA. The reason given is that the product is stateful by design. It is meant for long-running, asynchronous work: Anthropic runs the agent loop, tool execution and a sandboxed Linux container on its own servers, and each session holds its conversation history and sandbox state.

Mei can add one related point to her slide, which is that users can delete sessions and files at any time. The file also says the live public docs win if its contents drift.